Customer-owned storage, a bucket in your own cloud account, is mandatory for some Enterprise Frontier Safeguards (EFS, in beta) data and platform-dependent for the rest. Sealed Safety Data (prompts, responses, and model reasoning, encrypted in Anthropic's format) needs your bucket on every platform. Transcripts, which are readable copies of prompts and responses, and Safety Cases, which your team reviews, need your bucket on Claude Platform on AWS and on Claude Models on Google Cloud (Anthropic managed). On Claude Platform, a bucket for those two is optional.